`mcp-proxy` is the Docker Compose service whose log confirms that a Claude Enterprise MCP tunnel's proxy loaded a new certificate during a certificate authority (CA) replacement. Rerun this in the deployment directory:

```bash
docker compose logs --since 1h mcp-proxy
```

You are looking for `TLS certificate reloaded` stamped with a time later than the setup run. Should 2 minutes pass without it, create the proxy and tunnel client containers again. Hosts that you added to the install each need a copy of the new certificate.